A competitor-pricing dashboard uses Claude with `web_search` alongside a tool that queries the company's own sales table. Most responses arrive finished, but a few contain no final answer, and the developer had assumed searches always complete first.

`web_search` is a server tool, one that Anthropic runs on the Claude API. Its execution is usually complete when the response arrives, with two main exceptions.

The first is a paused server-side loop. At the loop's iteration limit, the response has `stop_reason: "pause_turn"`, and she re-sends the conversation, including the paused response, to continue.

The second is a turn that also calls a client tool, like her sales query, in the same group of parallel calls. The response has `stop_reason: "tool_use"` and a `server_tool_use` block with no result yet. The API runs that server tool after she returns the client tool results.